**A reply just came back with a conversation summary in it, and my user has typed another request. Do I start a fresh list of messages, or use a different call?**

Neither is needed. With threshold compaction on the Claude Messages API, a beta feature that summarizes older context at a token threshold, you keep the same `messages` list. Append the response that contains the `compaction` block, add the user's new message, and repeat the call with the same beta and the same edit. In Python:

```python
messages.append({"role": "assistant", "content": response.content})
messages.append({"role": "user", "content": "Now add error handling"})

response = client.beta.messages.create(
    betas=["compact-2026-01-12"],
    model="claude-opus-5-6",
    max_tokens=16000,
    messages=messages,
    context_management={"edits": [{"type": "compact_20260112"}]},
)
```

The `compaction` block has to be in that list for the conversation to proceed from the shortened prompt.